The `skills` and `tools` arrays of the `agent` object each hold one entry in the example response of the Claude API's beta Get Session (Amazon Bedrock) endpoint, which retrieves a Managed Agents session. The skill has type `sandbox_path` and the path `/opt/company-skills`. The tool entry has type `agent_toolset_20260401`, a `configs` array, and a `default_config` that is enabled with an `always_ask` permission policy.

```json
"skills": [
  {"path": "/opt/company-skills", "type": "sandbox_path"}
],
"tools": [
  {
    "configs": [],
    "default_config": {
      "enabled": true,
      "permission_policy": {"type": "always_ask"}
    },
    "type": "agent_toolset_20260401"
  }
]
```